Bringing the Model Context Protocol (MCP) specification in line with the JSON-RPC standard meant changing the code for a missing resource. As of 2026-01-28 the specification recommended `-32002` for that case, and the accepted replacement was `-32602`, the JSON-RPC code called Invalid Params. The proposal that made this change from `-32002` to `-32602` is SEP-2164, which now has Final status. It documents the design as accepted, and any later change is recorded in the current MCP specification and changelog.